A product manager at an accounting software firm is puzzled. The prompt for the team's agent works well in testing, yet engineers keep saying launch is far off, and their sprints fill with tasks that never touch the prompt.

Anthropic's Applied AI team, which works at the intersection of product, research and the customers building on Claude, describes this pattern in its post on building with Claude Managed Agents. In its view, infrastructure is what separates a prototype from a production agent. Beyond a good prompt, an agent needs somewhere to run the code it writes, credentials to reach your data, observable sessions, and infrastructure that scales with usage. The team says that all too often, teams burn development cycles on security, state management, permissioning and tuning the harness, the machinery that runs the agent's loop.